A print shop's developer keeps a list of actions that need the press operator's approval, and he worries about forgetting to update it as the driver grows. An ask-first list does have that gap: it approves whatever it doesn't name, including tools added later.

The `confirm` callable of the computer toolset, in beta in the Claude Python and TypeScript SDKs, can be inverted to fail closed. Four tools have no effect on the desktop: `screenshot`, `zoom`, `cursor_position`, and `wait`. Approve those and ask about the rest. In Python, with your own `ask_user()` prompt:

```python
from anthropic.tools.computer import BetaComputerConfirmContext

NO_EFFECT = {"screenshot", "zoom", "cursor_position", "wait"}


def confirm(context: BetaComputerConfirmContext) -> bool:
    if context.member in NO_EFFECT:
        return True
    return ask_user(f'Allow the "{context.member}" tool?')
```

A tool implemented next month is absent from `NO_EFFECT`, so it goes to the operator automatically.